`tool_results` is the list in which the Claude Cookbook's traditional tool calling loop, written with the Anthropic Python SDK, gathers the outputs for one Claude response. Every tool use block in the response adds one `tool_result` block, which is the structure that returns a tool's output to the model. When the iteration is finished, the whole list is appended as a single user message, and only then is the Claude API called again.

```python
tool_results = []
for block in response.content:
    if isinstance(block, (BetaToolUseBlock, ToolUseBlock)):
        result = tool_functions[block.name](**block.input)
        tool_results.append(
            {"type": "tool_result", "tool_use_id": block.id, "content": str(result)}
        )
messages.append({"role": "user", "content": tool_results})
```